# Two kinds of guardrail in Claude for Financial Advisors: a comparison

Anthropic's Claude for Financial Advisors plugin is made of skills and agents that are instructions, not code. Its README therefore sorts the plugin's guardrails into two groups. Several of them concern subagents, the plugin's helper agents that parse files or read from connectors (the links to third-party systems a firm uses).

| | Structural guardrails | Model-followed guardrails |
| :-- | :-- | :-- |
| How they hold | Through the tools a subagent is allowed or denied | Through the model following them, not through the runtime |
| File-parsing subagents | Allowlisted to read-only tools | None listed |
| Connector-reading subagents | Denied shell, file-write and web tools | Never call a connector's write or send tools |
| Writes | None listed | Advisor approval before any write |
| Arithmetic | None listed | Done in a shell that never sees document text |

Connector-reading subagents appear in both columns. Their lack of shell, file-write and web tools is structural, while their avoidance of a connector's write or send tools is a rule that the runtime does not enforce.

The distinction sits alongside a warning about input. Subagents read third-party content, including prospect statements, client emails, CRM notes and testimonials, and the README says to treat that content as untrusted. The rule is written into each extracting agent. It is also written into the `post-meeting` and `compliance` skills, whose main-conversation input is itself instruction-shaped.

For anyone adapting the agents, the README gives three pieces of advice: keep the read-only and shell rules in place, prefer connectors that expose read-only tools, and do not widen any agent's tool list without reviewing what that agent ingests.